The Skills setting in Claude's Organization settings now governs whether plugins work in the Claude desktop app on Team and Enterprise plans. According to a claude.com changelog entry, when Skills are off for an organization, plugins are blocked in the desktop app too, and the block includes Cowork and the Code tab. An owner keeps plugins working by turning Skills on, and a Help Center article lists the steps.